The retry wrapper in a freight-quote assistant scans responses for failure words and resends the request when it finds one. Lately it has been discarding perfectly good answers in the longest negotiation threads.

The trigger is a cache diagnostics result on the Claude API: `cache_miss_reason.type` equal to `unavailable`. It describes the comparison with the previous request, not the request itself, which was processed normally. It means that no diagnostic information was available. One cause is a very long conversation whose divergence lies beyond the comparison horizon. Another is a change to a prompt-affecting parameter such as `tool_choice` or `thinking` while `model`, `system` and `tools` match.

The wrapper should keep the answer and simply log the type. The developer should hold prompt-affecting parameters constant through each cached conversation, and if `unavailable` persists, work through the manual troubleshooting checks for prompt caching.